Pasting a YAML sample at the end of `values.yaml` can discard earlier settings of a Claude Enterprise MCP tunnel install. Helm reacts to a duplicated key by using its final block alone, and nothing warns the operator. A rollout `strategy` therefore belongs inside the existing `gateway` key, and `allowed_ips` lines are merged so that just one `upstream` key remains, beneath `gateway.config`. Docker Compose follows the same single-`upstream` rule, with that key at the top level of `config/mcp-proxy.yaml`.